If every search for brand materials comes back empty, the user should be advised either to supply documents by hand or to check that the platforms are properly connected. Claude is also to mark the run itself, flagging the discovery as "low coverage". Both instructions come from the error handling in the `discover-brand` skill of the Brand Voice plugin for Claude Cowork.